**Q: What's the retry policy if my server errors on a Managed Agents webhook? I need numbers to plan around deploy restarts.**

Anthropic makes up to three attempts for each event on each endpoint. The waits between attempts use exponential backoff with jitter (randomized spacing) and fall between 5 and 120 seconds.

One exception matters: a response that triggers auto-disable, meaning it causes the endpoint to be switched off, gets no retry. A `3xx` redirect is such a response, so avoid serving redirects from the webhook URL during a restart. With only three attempts in that backoff range, a longer outage can use them all up, and the event is then dropped.